**Decision guide: which question to ask Claude about Synapse data**

With the Synapse.org connector in place, Claude can answer several kinds of questions about items you have already located on Synapse. Choose the request by what you need to learn.

**You need to know what a project contains and how it is laid out.** Ask about structure. Authorized users can view the hierarchy of folders, files, tables and datasets inside a project, a view suited to organizing data assets and monitoring them.

```
Explain the files and folders in the public AACR Project GENIE project
```

**You need to know how one item is described.** Ask for custom metadata. Claude can retrieve it for entities in Synapse, such as a file's annotations and metadata or a dataset's custom metadata fields.

```
What are the annotations and metadata for file syn4553239?
```

```
Show me the custom metadata fields for dataset syn66364675
```

**You need to know where an item came from.** Ask for provenance, the information that helps explain past data processing. A file's processing history is one form of it, and a dataset's data lineage with its upstream dependencies is another.

```
Show me the data lineage and upstream dependencies for the dataset syn68719289
```

One condition applies to all three choices. Data access through the connector is governed by the access controls of each Synapse project. Some data are public, and other data need approval from Synapse's governance team before they can be accessed.